Two teams at a publishing company copied the same settings for dropping old tool output. The manuscript-checking agent runs well, while the fact-checking agent keeps repeating lookups it has already made. Their lead, Oskar, asks which numbers are correct.

No single pair is right for tool-result clearing in the Claude API (`clear_tool_uses_20250919`, beta `context-management-2025-06-27`). `trigger` is the context size past which clearing fires, and `keep` is the number of most recent tool results that survive. Good values depend on three things: how large the agent's tool results are, how often it revisits them, and whether re-fetching is cheap.

Changing the two values shifts how much an agent relies on its own notes versus calling tools again. Each team should test a few configurations against its own workload and compare `context_management.applied_edits` in the responses, which reports the tool uses and tokens cleared.